**Template: invitation to a test user of a Linked billing app**

Developers can adapt this message when inviting someone to try an unpublished app that uses Linked billing, a beta feature of Claude Platform.

---

Hello Marta,

Our app isn't live yet, so the only people who can link an organization to it are those on its **Test users** list. That list has room for 10 people, and we'd like you to be one of them. Please read these points before you accept.

**The charges are real.** Anthropic will charge the organization you link for the Claude API requests that our app bills to it, exactly as it would charge any customer. Because you are linking before the app is live, you must set a monthly spend cap, and it can't be higher than $50 USD.

**Your role matters.** Choose an organization in which you hold the Admin role or the Billing role. Colleagues inside our company can pick the organization that owns the app for as long as the app isn't live.

**Send the exact address of your Claude account.** Uppercase and lowercase letters are treated alike, but everything else must match. If your account uses `name@example.com`, an entry for `name+test@example.com` won't admit you, because the two count as separate addresses.

**Forwarding this invitation won't work.** The approval page turns away anyone who isn't listed, and if that person goes back to our app, we receive `access_denied`. Being a tester for another of our apps doesn't carry over either, since every app keeps a list of its own.